**I'm new to Claude plugins. I figured the "auxi" skill in the Auxi plugin is meant even for tiny jobs, like lining up a few things on one slide, and not just big deck projects. Have I got that right?**

Yes. The "auxi" skill, which ships in the Auxi plugin for working on PowerPoint through auxi, says in its description: "Use this skill for any PowerPoint request, even a small one". The description counts a request as relevant when it involves a presentation, a deck, slides or a .pptx file, and it names aligning among the tasks. Your alignment job therefore falls within the skill's stated scope. One condition applies: most of the plugin's tools need the auxi add-in to be running in PowerPoint.